**Check each tunnel** ends by handing control back. Once the Owner has compared the certificates and checked the tokens of a Claude Enterprise MCP tunnel, the compromise response picks up at whichever step sent you to the check, for example the step that archives the tunnel. A tunnel that failed the check doesn't have to be checked a second time.